A travel-planning app asks Claude to look up flights, hotels and weather. Most of the time the lookups go out together, but now and then they run one after another and the traveler waits. The developer wants the simultaneous pattern nearly every time.

Claude's latest models already have a high success rate at parallel tool calling unprompted, and a prompt can push it to about 100 percent. Anthropic's sample prompt is wrapped in `<use_parallel_tool_calls>` tags. This shortened adaptation keeps its three main rules:

```text
<use_parallel_tool_calls>
If there are no dependencies between tool calls, make all of the
independent calls in parallel. If a call's parameters depend on an
earlier call, call those tools sequentially. Never use placeholders
or guess missing parameters in tool calls.
</use_parallel_tool_calls>
```

The dependency rule matters here. A hotel search that needs the arrival date from a flight result should wait for that result, with no guessed date filled in.